A crop-planning service for small farms listens to each child thread of its Claude Managed Agents session: one for soil, one for weather, one for seed prices. When the spending cap stops a job, the service wants to log what was spent, yet no spending summary ever arrives on those connections.

That summary is the `session.usage` event, and child threads' own streams do not carry it. It appears in two places:

```
GET /v1/sessions/{id}/events/stream
GET /v1/sessions/{id}/events
```

The first is the session stream (Server-Sent Events), and the second is the session's events list, which is polled.

Reading the session stream also saves a call. When a session pauses at its budget, `session.usage` always immediately precedes the `session.status_idle` event with `stop_reason: budget_reached`. The service therefore sees the final cost of the work that hit the cap without an extra fetch.